An agent on the Claude API compacts its conversation while one async tool call, answered earlier with `status: "running"`, is unfinished. Removing or changing that call after the compaction summary is risky, and so is touching its latest result from before the summary. Similar risk comes, for example, from changing a result that precedes a response containing a thinking block, or from adding or altering the wait tool entry. Simply sending running and late results is safe. The test that such edits can fail is the prefix check of preserved thinking, and the consequence of failing varies by model.